**Q: At Code with Claude: Extended San Francisco, could attendees just walk up to office hours whenever they had a gap, the same as the demos?**

Not quite, because the two worked differently. At Anthropic's event on May 7, 2026, both demos and office hours were scheduled to run all day. Demos were the drop-in option, and attendees were invited to stop by for one between sessions. Office hours were not drop-in: Anthropic told attendees to sign up for them in advance.